To check on its hourly occupancy-summary agent, a parking garage operator counts the sessions created each day. Yesterday's count was 23, and the missing hour left nothing to inspect.

Counting sessions can't explain a gap, because a trigger that fails never creates a session. A scheduled deployment, the beta Claude Managed Agents feature that starts sessions on a cron schedule, can fail to trigger for various reasons. Its `environment` resource may have been archived, for example, or session creation may have been rate-limited.

Each attempt generates a **deployment run** record, which tracks success or failure independent of the session lifecycle. The operator should read those records instead, here with the Python SDK:

```python
for run in client.beta.deployment_runs.list(
    deployment_id=deployment.id,
):
    print(run.created_at, run.session_id or run.error.type)
```

An attempt that was rejected appears in this list with its error type where a session ID would be.